A developer who just joined a grocery delivery team wants to find the one place that says which model the hosted shopping assistant uses and how many tools it has.

In Anthropic's commerce-agents repository, that place is the Managed Agents manifest, `shopping-agent/agent.yaml`, found inside the `shopping-agent/managed-agents` directory. A manifest is the file that defines the hosted agent. This one sets the model and effort and declares 5 skills, 13 storefront tools and 7 presentation tools.

Next to it is `shopping-agent/system.md`, the system prompt. It is derived from `shopping_agent.prompt.build_static_system`, and its header lists what differs from that function's output. If the developer wonders why the hosted prompt reads differently from the library's prompt, the header of `system.md` is the first thing to read.